# Worked example: adding a package and an example to the Anthropic C# SDK

Suppose a contributor adds a new package with a user-facing helper to anthropics/anthropic-sdk-csharp. The repository's CLAUDE.md determines which files the pull request touches.

**Registering the package.** The project goes into the root `Anthropic.sln`, because whatever that solution contains is what gets built, packed and published. A new package additionally needs an entry in `release-please-config.json`, an entry in the manifest `.release-please-manifest.json`, and a line in the root `CHANGELOG.md`, an index maintained by hand. Package versions (`VersionPrefix` and the manifest) and the per-package `src/*/CHANGELOG.md` files are otherwise written by release automation.

**Compiling for netstandard2.0.** The helper uses `required` and `init`. On netstandard2.0, those two, `[NotNullWhen]` and similar features compile through `Shims.cs`, which packages other than the core one pick up by compile-linking the file. The contributor links it, since a project that omits the link does not have these features.

**Writing the example.** New user-facing helpers usually come with an example. The example project targets `net8.0`, should read its credentials from the environment, and has to be added to `examples/Anthropic.Examples.sln`. The build script compiles examples through that solution, and the lint script fails if a project under `examples/` is absent from it.

**Checking the work.** The repository's entry points are `./scripts/{bootstrap,build,test,format,lint}`. Because C# and project files changed, `format` and `lint` have to be run before pushing:

```bash
./scripts/build
./scripts/format
./scripts/lint
```

Here `build` covers both solutions, `Anthropic.sln` and `examples/Anthropic.Examples.sln`.

**Describing the pull request.** User documentation lives outside the repository, so the contributor notes in the PR what needs documenting.